**Q: Most people using my skill need the basics and a few need niche features. How should I lay it out?**

This case fits "Conditional details," the third pattern for progressive disclosure (staged loading of skill content) in the skill-creator skill from Anthropic's financial-services repository. You show basic content in SKILL.md and link to advanced content. Part of the guide's DOCX-processing example reads:

```markdown
## Editing documents

For simple edits, modify the XML directly.

**For tracked changes**: See [REDLINING.md](REDLINING.md)
**For OOXML details**: See [OOXML.md](OOXML.md)
```

Simple edits are handled inline. According to the guide, REDLINING.md, which covers tracked changes, and OOXML.md, which covers OOXML details, are read only when the user needs those features.